Prompt caching on Claude Fable 5.2 and Claude Mythos 5.2 has three prices, in USD per million tokens (MTok). A 5-minute cache write is $10/MTok, a 1-hour cache write is $16/MTok, and a cache read is $0.20/MTok. Reads include both hits and refreshes. The read price comes from multiplying the $8/MTok base input price by 0.025, a multiplier that Claude Fable 5.1 and Claude Mythos 5.1 also use.